Copying configuration files from the old deployment and editing the certificate lines looked like the quickest route for a museum's developer, who is rebuilding the link between Claude and the exhibit-inventory server with a different certificate arrangement. He also wonders whether he should create a new tunnel for it.

Neither step is part of the procedure for an MCP tunnel in Claude Enterprise. To change the certificate option, he sets up the second install by following the Helm setup or the Docker Compose setup from start to end, as another install of an existing tunnel.

He brings two decisions into that setup: the new certificate option, and any replica count that he chose earlier. On Helm that count is `gateway.replicaCount`, picked so that all installs total at most three tunnel clients (pods and hosts). The second install also uses another install name and a new directory.